`additionalProperties` has to be `false` on every object in a raw JSON schema sent to Claude's structured outputs feature, which makes Claude's response follow the schema passed in `output_config.format`. The rule covers each object in the schema, so the top-level object alone is not enough when other objects are nested inside it.

```json
{
  "type": "object",
  "properties": {
    "name": {"type": "string"}
  },
  "required": ["name"],
  "additionalProperties": false
}
```